A traveling nurse has accepted a contract in another city that lasts several weeks, and her dog is coming along. Before choosing a place, she wants to set prices and amenities side by side for longer stays that allow pets.

She can do this with the Wyndham Hotels and Resorts plugin for Claude. Its Claude marketplace listing says users can compare hotel amenities and prices across Wyndham Hotels & Resorts' portfolio. The range it names runs from affordable hotels and airport stays to beach resorts, extended-stay options, pet-friendly rooms and business accommodations. Two of those categories, extended-stay options and pet-friendly rooms, match what she needs. After comparing them in conversation with Claude, she continues to Wyndham Hotels & Resorts to book directly.